Claude Academy, Anthropic's learning site, connects to whichever Claude account or organization is signed in at claude.ai at the moment the learner authorizes it. This matters for people with multiple accounts or organizations, who may end up connected to the wrong one. Switching takes three steps: sign out of claude.ai, sign back in with the account you want, and try the Academy sign-in again.